**Worked Example: Matching Three Requests to NetSuite SuiteSkills**

Suppose a user has added the NetSuite SuiteSkills plugin from the Claude marketplace and sends three messages. The plugin is divided into skills, each with a description of when it is used, and the exercise is to match every message to a description.

*First message: "I just connected. Where do I start?"* This fits netsuite-suiteskills-onboarding, the skill for orientation to SuiteSkills or to a connected NetSuite. Its description lists both cues, having just connected and asking where to start. Asking to get started, asking "what can I do," or asking which skills are available would fit it equally well.

*Second message: "Help me triage these customer service orders."* The wording lines up with Customer Service Order Triage, a task named under netsuite-suiteskills-customers-sales. That skill is used for Customers & Sales work, and it also includes Advanced Pricing Price Rule Review, Customer Support Assistant, Knowledge Base Quality Assistant and Lead Management Assistant.

*Third message: "Is this item available in inventory?"* The closest named task is NetSuite Inventory Availability Lookup, which belongs to netsuite-suiteskills-operations, the skill for Inventory and Operations. Other tasks in the same skill include Fulfillment performance insights, Inventory Exceptions Review, Transaction Inventory Impact and Inventory movement insights.

The three messages therefore correspond to three different skills: onboarding for the opening question, customers and sales for the order triage, and operations for the availability check.